**The output total that came out too high**

A data analyst's dashboard for a TypeScript Agent SDK app shows more generated tokens than expected. Her formula adds the reasoning count to the output count for each model.

That sum counts the reasoning twice. In `ModelUsage`, the per-model statistics returned in result messages, the optional `thinkingTokens` field counts the thinking tokens the model generated, and `outputTokens` already includes them. The two must not be added together.

```typescript
const generated = (u: ModelUsage) => u.outputTokens;       // already includes thinking
const ofWhichThinking = (u: ModelUsage) => u.thinkingTokens; // may be undefined
```

Two conditions affect her chart. `thinkingTokens` requires Agent SDK v0.3.257 or later. It is also absent until a turn runs on a Claude Code version that records it, so a resumed session that began on an earlier version reports only a partial count.